**`docker compose up --build -d` and `helm upgrade` for starting sandboxes**

```
docker compose up --build -d
```

This command starts sandboxes on Docker Compose after a self-hosted Claude Managed Agents restore and applies `CMA_SANDBOX_WORKSPACE_KEEP` set to `0`, whereas `docker compose start` keeps the old value. Start your workers before it. On Kubernetes, run `helm upgrade` on each release of the sandbox chart, which starts its dispatcher with `dispatcher.retentionDays` at `0`. If it stops on a conflict over `.spec.replicas` alone, run it again with `--force-conflicts`. Don't scale the dispatcher up first, and don't use `helm rollback`, which can raise the value again.